**`organization_installation_preference` when a plugin has no setting of its own**

`organization_installation_preference` is the organization-wide installation value that a plugin reports in the Plugins API for Claude Enterprise organizations. A plugin that holds no organization-wide setting takes this value from its marketplace's `default_installation_preference`, and plugins added to the marketplace afterward do the same. The default is written with `POST /v1/organizations/plugin_marketplaces/{marketplace_id}`, using an Enterprise Admin API key that has the `write:plugins` scope. The response is the marketplace object. Organization-owned marketplaces accept the call whether they are `manual` or synchronized, while a member's personal marketplace answers `403`.